**Workspace service account endpoints in the Claude API**

The Claude API has five endpoints for working with service accounts as members of a workspace. They use only two paths. The shorter path names a workspace and ends in `service_accounts`, and the longer path adds the ID of one service account.

Two operations use the shorter path, `/v1/organizations/workspaces/{workspace_id}/service_accounts`. A `GET` request there is List Service Account Workspace Members, and a `POST` request there is Create Service Account Workspace Member.

Three operations use the longer path, `/v1/organizations/workspaces/{workspace_id}/service_accounts/{service_account_id}`. `GET` is Get Service Account Workspace Member, `POST` is Update Service Account Workspace Member, and `DELETE` is Delete Service Account Workspace Member.

```
GET    /v1/organizations/workspaces/{workspace_id}/service_accounts
POST   /v1/organizations/workspaces/{workspace_id}/service_accounts
GET    /v1/organizations/workspaces/{workspace_id}/service_accounts/{service_account_id}
POST   /v1/organizations/workspaces/{workspace_id}/service_accounts/{service_account_id}
DELETE /v1/organizations/workspaces/{workspace_id}/service_accounts/{service_account_id}
```

All five share one authentication rule. Each request requires an OAuth access token that carries the `org:admin` scope, and Admin API keys are not accepted. The rule holds for List and Get just as it does for Create, Update and Delete, so an Admin API key cannot be used even to list a workspace's service account members. A suitable token has two possible origins: the command `ant auth login --scope org:admin`, or a workload identity federation (WIF) rule. The endpoint reference points to "Manage WIF with the Admin API" for more on the subject.